**Can an organization with zero data retention also enable HIPAA readiness?**

*A general question about Claude Models on Google Cloud (Anthropic managed): both options are supported, so I assumed they could be stacked on one organization.*

Enabling HIPAA readiness in the Claude Console requires an organization without a zero data retention (ZDR) arrangement. When an organization on Claude Models on Google Cloud (Anthropic managed) already has ZDR, the route is to set up a separate Anthropic organization in another Google Cloud project and enable HIPAA readiness there.

Pricing has to be in place for that second organization too. It needs active negotiated pricing with Anthropic, since that is one of the requirements for enabling HIPAA readiness. The plan therefore has two parts: a different Google Cloud project for the separate organization, and active negotiated pricing for that organization.